A publisher of school atlases uses Claude on Google Cloud for its map-caption tool, and a sister imprint uses Microsoft Foundry. One Python developer maintains a shared library and wants SDK code to execute the place-name lookup in both. She wonders whether choosing the Anthropic managed Google Cloud offering over the Google managed one would open up Managed Agents.

For the tool runner it changes nothing. Claude Models on Google Cloud (Anthropic managed), Claude Models on Google Cloud (Google managed) and Microsoft Foundry each list the tool runner only for the Messages API, with beta status and all models.

The shared library should therefore build on `client.beta.messages.tool_runner`, with the lookup defined using `@beta_tool`. The runner executes tools when Claude calls them and manages conversation state. Tool runner support for Managed Agents is listed only for the Claude API and Claude Platform on AWS.